An admin-required sandbox stays in force against a project's own configuration as of Claude Code 2.1.285: project settings have no way to switch it off or widen it. Three related moves are blocked as well, namely reopening managed read-denies, extending a strict allowlist, and swapping out the proxy behind a managed deny list. All four limits came from a change to Claude Code's sandbox settings.